**`service_tier`, `speed` and `server_tool_use`**

Three nullable fields in the `usage` object of Claude's beta Messages API describe how a request was handled. `service_tier` says which tier the request used: `"standard"`, `"priority"` or `"batch"`. `speed` gives the inference speed mode, either `"standard"` or `"fast"`. `server_tool_use` is an object that reports the number of server tool requests. An excerpt of `usage` might contain:

```json
{
  "service_tier": "priority",
  "speed": "standard",
  "server_tool_use": null
}
```